**I pasted the `issuer` link from my `wag` credential into Chrome and nothing opened. Is my setup broken?**

That's expected, because the issuer URL is an identifier and doesn't open in a browser. When you create a `wag` credential for workload authorization grants (a Claude Managed Agents beta, available by request), the response's `auth` object includes a value like this:

```json
"issuer": "https://identity.anthropic.com/issuers/iss_abcdefghijklmnopqrstuv"
```

The URL identifies your organization in every grant, the short-lived JWT that Anthropic signs when an agent calls the MCP server. All of your organization's `wag` credentials share the same issuer. Copy the full URL and register it with the MCP server's authorization server.